# Readiness checklist before delegating smart reports in Claude Enterprise

Smart reports show how an organization uses Claude, and delegation lets chosen non-admin members run them on part of the organization. Confirm each item before you add anyone.

**1. Plan and configuration.** The organization is on a Claude Enterprise plan. It does not use customer-managed encryption keys (CMEK), a HIPAA configuration or a hybrid deployment, since smart reports aren't available with any of these. If the organization uses zero data retention, smart reports are unavailable for Claude Code.

**2. The feature switch.** "Smart reports" is turned on in **Organization settings > Capabilities > Analytics**.

**3. Each future delegate's access level.** Every person is on **Custom roles**, a level set member by member in **Organization settings > Members**. Anyone who isn't will be greyed out on the **Manage access** screen and labelled **Not on Custom roles**. If you fix the level while that screen is open, close and reopen it before adding them.

**4. Something to assign.** A delegate reports only on a scope, made of groups, departments or cost centers.

- Groups are taken from **Organization settings > Groups**.
- Departments and cost centers appear as choices only if your identity provider provisions members through SCIM with those attributes.

**5. Scope size.** No person needs more than 50 groups, 50 departments or 50 cost centers. The cap is 50 of each kind per person.

With these confirmed, go to **Analytics > Smart reports** and click "Manage access."